A language-tutoring app runs lessons as a long tool-using conversation. The developer knows the ideal moment to condense the history: right after a lesson unit ends, before the next one begins.

The Claude SDK tool runner (beta), which automates the tool-calling loop, can compact when the code chooses. In Python the method is `compact_before_next_turn()`, available in `anthropic` 1.7.0 and later. In TypeScript it is `compactBeforeNextTurn()`, available in `@anthropic-ai/sdk` 0.127.0 and later. Both need the beta `compact-2026-09-04` instead of `compact-2026-01-12`, which belongs to server-side compaction with a `compact_20260112` edit. The tutoring app enables `compact-2026-09-04` and calls the method when a unit finishes. Supported models and platforms are named in the Availability section of `https://platform.claude.com/docs/en/build-with-claude/compaction-on-demand`.